**Does Claude decide when a metric is anomalous?**

No model takes part in spotting a breach in the Stage 6 monitoring loop of Claude Academy's AI-native SDLC playbook. Claude is brought in only after a metric has crossed a control band, meaning a range around its usual level. Noticing the breach is deterministic work: usually a rolling-window mean and standard deviation, combined with rules such as Western Electric that flag gradual drift in addition to sudden spikes. That job belongs to the detection script, which the team keeps under version control and covers with unit tests.